**Telling a healthy plant from broken data**

The same figure can have two explanations: the plant really is fine, or the data behind the figure is broken. A skill is meant to consider both explanations before it reports any number, and when it has no way to distinguish them, it is meant to state that openly and not choose one. This check is the core rule that Anthropic's Claude for Manufacturing plugin sets out in its shared file `absent-is-not-zero.md`.